**Q: Using Claude Code in VS Code, I got a warning that part of my session couldn't be saved. What should I do, and would I know if a resumed session were missing messages?**

Follow the warning, which says how to save the session with `/compact`. Claude Code 2.1.332 (November 25, 2026) added that warning in VS Code and in Claude Desktop's Code tab for when part of a session couldn't be saved.

On your second question, yes. The same release added a notice in both places that appears when a resumed session's earlier messages weren't loaded. The terminal already showed that notice.